**Worked example: matching advertising tasks to TikTok for Business tools**

An advertiser is reading the Claude marketplace listing for TikTok for Business, a plugin for creating, managing and analyzing advertising campaigns on TikTok. The listing says that the plugin's MCP (Model Context Protocol) server exposes four core functions as tools: campaign management, performance reporting, audience configuration and creative operations. The advertiser goes through the four and looks for tool names that fit each one.

For audience configuration, two names stand out. One is `dmp_custom_audience_list_get` and the other is `dmp_saved_audience_list_get`, referring to custom audiences and saved audiences.

Creative operations point to three tools: `creative_portfolio_list_get`, `file_image_ad_search` and `file_music_get`.

Under campaign management, the advertiser places the ad creation tool, `smart_plus_ad_create`.

Performance reporting leads to `report_integrated_get`, the reporting tool. Nearby in subject are `pixel_list_get` and `custom_conversion_list_get`. If the work involves an app, the plugin also lists `app_info_get`, `app_list_get` and `app_optimization_event_get`.

This matching rests on the tool names. The listing gives the four functions in its description and the tools in a single alphabetical list, without assigning any tool to a function. What it does say about the tools as a set is that they are "reliable, production-ready" and that they allow AI agents to manage, optimize and report on TikTok advertising "through simple, structured instructions."